**Keeping Windows security policy from blocking the Cowork workspace**

Windows security policy can block Cowork, Claude Desktop's agentic workspace, which runs Claude's shell commands in a virtual machine. For Claude for Government fleets whose baseline controls service logons through Group Policy or MDM, check SID `S-1-5-83-0`, which is the built-in group `NT VIRTUAL MACHINE\Virtual Machines`. That group must not be listed under **Deny log on as a service**, and it must be among those granted the **Log on as a service** right.